A hobbyist found a catalog of add-ons for Claude Code whose name looked almost exactly like an official-sounding one. Months earlier it had loaded without complaint. After updating, it stopped loading, and a friend who tried to add the same catalog was turned away.

Both results come from one change in Claude Code 2.1.280 to plugin marketplaces, the catalogs from which plugins are installed. Some marketplace names are reserved. Starting with 2.1.280, a marketplace whose name imitates a reserved marketplace name is refused when someone tries to add it, which is what the friend met. If such a marketplace had already been added, it stops loading, which is what happened to the hobbyist. Having added it before the update gives no exemption, because the rule turns on the imitating name.